# Hosts, clients and servers in the Model Context Protocol

The Model Context Protocol (MCP), in specification version `2026-07-28`, divides work among three roles in a client-host-server architecture. The protocol is built on JSON-RPC and concentrates on exchanging context between clients and servers. Its structure lets users bring AI capabilities into many applications while security boundaries stay clear and concerns stay separate.

**The host.** The host process contains and coordinates everything on the application side. A single host can run many client instances. It creates and manages them, and it controls their connection permissions and their lifecycle. Security policies, consent requirements and user authorization decisions are handled here. The host also coordinates integration with the AI model (LLM) and aggregates the context that arrives through its clients.

**The clients.** A client is created by the host and talks to one server only. The relationship is 1:1, so a host that works with three servers runs three clients. Each client carries protocol messages in both directions, looks after subscriptions and notifications, and keeps the security boundaries between servers intact.

**The servers.** A server supplies specialized context and capabilities, exposed through the MCP primitives: resources, tools and prompts. Servers run independently of one another, each with a focused responsibility, and they must respect security constraints. Location is flexible. A server for files and Git, or for a database, can be a process on the local machine, while a server for external APIs can be a remote service on the internet.

When deciding where a piece of logic belongs, match it to the role. A consent requirement is enforced by the host, message routing for one server is done by that server's client, and a database tool is exposed by a server.